Claude Code 2.1.317 added two safeguards that tell the user what is about to happen or what has been set up. One is a check on web and shell tool calls: before such a call sends the user's account email address to the network, Claude Code asks. The other is a warning in the `/schedule` command, shown when a new cloud scheduled task gets connectors the user did not ask for. That warning also explains how to remove them.